Rafael, a backend developer at an agriculture technology firm, wants his trace deliveries to identify themselves with a custom client string. When that header is refused, he tries swapping the hyphen in its name for an underscore, and it is refused again.

In the Anthropic Terraform provider, the `headers_wo` argument of `anthropic_telemetry_destination` sets request headers for each telemetry delivery, but reserved names are rejected. Examples include `host`, `cookie` and `user-agent`, along with any name that starts with `content-`, `proxy-`, `x-forwarded-` or `anthropic-`.

The underscore does not get around the rule, because for this check `_` in a name counts as `-`. A header named `user_agent` is treated like `user-agent`, and `anthropic_team` falls under the `anthropic-` prefix. Rafael needs a header name that is not reserved, keeping in mind that the names above are examples rather than the full list.